**Q: I'm writing an MCP client, and servers sometimes hand me a `requestState` string. It would be handy to decode it and show progress in my UI, or tuck a field of my own into it. Any problem with that?**

Yes, both ideas break the rules. In the 2026-07-28 Model Context Protocol specification, `requestState` is an optional field of `InputRequiredResult`, the result a server returns in a Multi Round-Trip Requests exchange when it needs more input. It is an opaque string meaningful only to the server. Clients MUST NOT inspect, parse, modify or make any assumptions about its contents.

The server uses it to encode the context it needs, and your client's job is to echo it back on the retry. Since the field is optional, some results won't include it.